**I'm hunting for a "purchase" or "send message" action type to gate in the Claude computer toolset. What is it called?**

No such action exists. In the beta computer toolset of the Python and TypeScript SDKs, placing an order or sending a chat message reaches you as a plain `left_click`, `type`, or `key` call. Your `confirm` callable, the function that approves or refuses calls, gets the tool and its input. It doesn't get the screen, so a click on a checkout button and a click on empty space both look like a `left_click`.

Work from the application list instead. Look at what Claude can reach on that desktop, and choose the tools that need approval accordingly. With a messaging app installed, for instance, both keyboard tools and clicks can have real effects.